Priya builds a scheduling assistant in Python for a small physiotherapy clinic. It can already tell patients today's date by calling a function, and now she wants it to set reminders too. She expects to rework the whole conversation loop.

She doesn't need to. In Claude tool use, where Claude requests function calls that the developer's code then runs, adding a tool is routine once the core tool-handling infrastructure exists. The Claude Academy course on Claude with Google Cloud's Vertex AI uses three steps. First, add the tool's schema, the description Claude reads, to the `tools` list in the course's `run_conversation` function. Second, add a case for the tool in the `run_tool` dispatcher. Third, implement the actual tool function. For a reminder, the second step is one more branch:

```python
    elif tool_name == "set_reminder":
        return set_reminder(**tool_input)
```